**Changing a plugin listing without taking it down**

A developer who wants Anthropic's directory to list something different for a live plugin does not need to delist it. **Delist plugin**, in the developer portal at claude.ai/directory/manage, stops updates for people who installed the plugin and may remove their copy, and a later **Relist plugin** request can be declined. The route for changing what is listed is to update the published plugin, by merging to the GitHub branch the directory tracks or by changing the tracked tag.